An investment officer at an insurance company must report on a bond holding: who issued it and on what terms, when cash arrives, what happens if all rates shift together, and how risky it is.

The Fixed Income Analytics (YieldBook) category on LSEG's LFA MCP Server, placeholder `~~yieldbook` in the LSEG Financial Analytics Plugin, has four tools that match those questions:

- `yieldbook_bond_reference` gives reference data: security type, sector, ratings, coupon, maturity and issuer.
- `yieldbook_cashflow` projects future coupon and principal payment schedules.
- `yieldbook_scenario` shows price and yield under parallel rate shifts, in which rates at all maturities move equally.
- `fixed_income_risk_analytics` returns OAS (option-adjusted spread), effective duration, key rate durations and convexity.

The fourth tool belongs to this category even though its name lacks the `yieldbook_` prefix.